# Glossary: context management terms on the Claude API

**Active context.** What Claude is working from at a given point in a conversation. Response quality degrades as a conversation grows, which is the reason to keep the active context small.

**Compaction.** A Claude API feature that condenses older turns into a summary. It does two jobs: a long conversation or agent task stays within the context window, and the active context stays small.

**Compaction on demand.** One of the two server-side kinds of compaction, in beta, with a beta header of its own. It covers more common use cases than the other kind, and Anthropic advises using it wherever it is available.

**Compaction at a token threshold.** The second server-side kind, often shortened to threshold compaction. It is also in beta, under a separate beta header.

**Compaction block.** The block that the API returns to carry the summary.

**Compacting again.** With compaction on demand, a conversation that already opens with a compaction block can be compacted once more after it has grown long again.

**Custom summarization prompt.** A prompt you supply for compaction on demand when the default summary leaves out something a later turn depends on. It takes the place of the default prompt and isn't added to it.

**Context editing.** A different Claude API feature, often considered alongside compaction. It clears old tool results or old thinking blocks according to rules. Pick it over compaction when that material should be removed instead of summarized.